**Q: My MCP client has picked an authorization server from the Protected Resource Metadata. Do I register next?**

One step comes before registration. In the Model Context Protocol (MCP) authorization flow, specification version 2026-07-28 for HTTP-based transports, the client next sends a GET request to the authorization server's metadata endpoint. It tries the OAuth 2.0 and OpenID Connect discovery endpoints in priority order, and the server returns its metadata, which describes its endpoints and supported capabilities. Your client MUST support both discovery mechanisms, OAuth 2.0 Authorization Server Metadata (RFC 8414) and OpenID Connect Discovery 1.0, while an authorization server MUST provide at least one. The client registration step, which supplies the client ID, follows once the metadata is retrieved.